**Q: I gave my agent some skills, ran it in the claude-quickstarts docker-memory setup, and it behaved as if it had none. The log shows a failed download. Bug?**

It is a known trade-off of the demo's design. The skills API takes the environment key and not the per-session token, and the docker-memory demo keeps that key out of containers. An agent with skills therefore runs without them: the worker logs the failed download and carries on. There are two ways to get skills. You can pass the environment key into the container as the `docker/` demo does and accept its weaker isolation, or you can bake the skill files into the image.